**I'm new to this and writing a parser. What does the top level of the response look like when I list invites through the Claude API?**

A response from List Invites (`GET /v1/organizations/invites`, beta organization API) has four top-level fields:

- `data` is an array of `BetaOrganizationInvite` objects, the invites themselves.
- `first_id` is the first ID in `data`.
- `last_id` is the last ID in `data`.
- `has_more` is a boolean that says whether more results exist in the page direction you requested.

Both `first_id` and `last_id` are typed as string or null, so your parser should handle a null. Read `has_more` relative to the direction you are paging in.